**Q: My retry wrapper around the Claude API retries on every HTTP error. Which ones should it give up on right away?**

Six status codes are non-retryable, and your wrapper should surface them instead of looping:

- 400 `invalid_request_error`: invalid request format or parameters
- 401 `authentication_error`: invalid or missing API key
- 402 `billing_error`: a billing or payment problem
- 403 `permission_error`: not allowed for this credential
- 404 `not_found_error`: unknown endpoint, or a model that isn't found or isn't available to your organization
- 413 `request_too_large`: the request exceeds size limits

Each of these points at the request, the credential or the account, so that is where the fix goes. One further case belongs on the stop list: a 429 `rate_limit_error` caused by a monthly spend cap, even though other 429s are retryable.